**One log query for the whole cluster, or one per environment?**

*Self-hosted Claude Managed Agents, Kubernetes, moving off 0.16.0. We have several environments. I searched the `cma` namespace for sessions whose volumes might be deleted. Am I done?*

You have covered only one environment. The dispatcher (`deployment/cma-dispatcher`) manages an environment's sandboxes, so the search has to be run for each environment, with that environment's namespace in place of `cma`:

```bash
kubectl -n cma logs deployment/cma-dispatcher --since=6m \
  | grep "could not check the claim's session" | grep "403 Forbidden"
```

The matching lines identify sessions that were deleted or lost in a restore. An upgrade from 0.16.0 or earlier can permanently delete their `/workspace` volumes, so run the command in every namespace and copy the files you need while the old release is still running.